A payroll team's reconciliation agent already works: Claude calls a timesheet tool and a ledger tool, then reports mismatches. A pull request adds reasoning by setting the `thinking` field and changes nothing else. The reviewer wonders what a one-line change leaves unexamined.

When thinking runs together with tool use on the Claude API, four things need attention:

- **Blocks to send back:** which blocks from the response the loop returns to the API.
- **Changes during a turn:** what happens if something is altered while a turn is in progress.
- **Tool choice:** how the loop's tool choice works with thinking.
- **Where thinking appears:** it can come between tool calls, so the parser can't expect it only at the start.

Cost belongs in the review as well. Every request of the loop has its own `max_tokens`, while a task budget for the whole loop is a target and not a cap.